**Zero data retention and self-hosted memory stores**

Zero data retention (ZDR) status for memory stores in self-hosted sandboxes is that of Claude Managed Agents (beta) as a whole: not eligible. One exception applies, namely self-hosted Managed Agents under Legacy ZDR. Sessions in Managed Agents are stateful resources, and a session's transcript persists until you delete it.